**A handout that can go straight to the class**

A teacher who wants to print a math check and pass it out unchanged needs a page with nothing on it beyond the questions. Such a page has a line for name and date, the prompt for each item, and either answer choices or room to write a constructed response. Four things stay off it: a meta block, any correct-answer marker, a source label and language about next steps. In Anthropic's `k12-check-for-understanding` skill, from the anthropics/k12-teacher-skills repository, that handout is the file `cfu_[topic-slug]_student.html`.